**Q: In the plugin-dev multi-stage workflow template, every user goes through the full set of questions, including load balancing and caching, right?**

No, those questions are conditional. The multi-stage interactive workflow template in the plugin-dev command-development skill, a pattern for Claude Code slash commands, has four stages. Stage 1 uses the AskUserQuestion tool to ask about deployment basics. Stage 2 covers advanced options only if the user selected "Advanced" deployment in Stage 1, in which case it asks about load balancing strategy, caching configuration and security hardening options. A user who selected "Simple" skips those questions, and the command uses sensible defaults. Stage 3 shows a summary of all selections and asks for confirmation. Stage 4 executes the setup steps based on the confirmed configuration.